A student defending a tenant with no heat reads his research plan and notices that it names no court decisions. He asks his supervisor whether something went wrong.

Nothing did. The `research-start` skill in Anthropic's legal-clinic plugin (anthropics/claude-for-legal) tells Claude to list areas of case law to investigate, not cases, so that the student finds the cases. Its habitability example gives four areas. The first is state supreme court or appellate decisions on the implied warranty of habitability, looking for the leading case that established the doctrine. The second is which conditions qualify, heat specifically if any cases address it. The third is procedural prerequisites: whether the tenant had to give notice, withhold rent or use escrow. The fourth is the remedy, either an offset against rent owed or a separate damages claim.